The sports desk at a regional newspaper signed up for a photo-wire service, and a developer is saving its password so that Claude can fetch images from Slack. The request fails with `credential_host_restricted`, though the desk's own setup has no rule about that host.

The Claude Tag API returns this error when you add a credential for a host that any of your Bundles blocks on port 443. The block entry may live in another team's Bundle, and a block entry matches every port by default. To find it, list each Bundle's domain entries with the Python SDK:

```python
client = anthropic.Anthropic()

domains = client.beta.organization.claude_tag.bundles.domains.list(
    "capp_011CZkZjLP1cWxj5EtMmdgbq"
)

for domain in domains:
    print(domain.id, domain.match.hosts)
```

Deleting the entry can widen Claude's access, so check its purpose first. The API is a beta for Claude Enterprise organizations only.